To give a system prompt its own cache point while the message history is cached without manual markers, a Claude Messages API request mixes both prompt caching methods. Write `system` as a list of text blocks and attach `cache_control` to the block, which makes an explicit breakpoint. A second `cache_control` at the top level of the body then enables automatic caching for the conversation. The relevant fields look like this:

```json
{
  "cache_control": { "type": "ephemeral" },
  "system": [
    { "type": "text", "text": "...", "cache_control": { "type": "ephemeral" } }
  ]
}
```